Limiting a Claude workspace's batch usage comes down to one dial, requests per minute, and limiting its web search usage comes down to another, tool uses per second. In the Rate Limits API these are `requests_per_minute` on a `batch` group and `tool_uses_per_second` on a `web_search` group. Removal is less restricted, so a cleanup script may send `{"type": "tokens_per_day", "value": null}` even to a batch group, because every settable type can be cleared on model, web search and batch groups alike. Both actions use Set Workspace Rate Limits, which isn't available on Claude Platform on AWS.